A URL marketplace in Claude Code, meaning a plugin marketplace with the `url` source type, downloads only the `marketplace.json` file. Claude Code doesn't fetch plugin files by relative path from that server. The plugins that such a marketplace lists therefore need a plugin source other than a relative path, such as an archive URL, and that URL can be on the same host. If the plugins use relative paths, a Git-based marketplace is the one to use.